**Q: A new model just posted great public scores. That tells me it'll be better for my research, right?**

Not reliably. According to the Claude Academy course AI Fluency for Scientists (beta), new models come out often and their public scores say little about your own work. The course's answer is a personal benchmark: five tasks that give you a repeatable way to measure whether AI is improving at what you care about. With it in hand, you can tell in minutes whether a new model is better at your work. The part "Set benchmarks for the progress that matters to you" also has you decide in advance what you will do when a model turns out to be better.